**Common tool permissions in Claude Code Action**

Claude Code Action's solutions guide (`docs/solutions.md` in `anthropics/claude-code-action`) lists four common tool permissions. `Bash(gh pr comment:*)` covers PR comments. `mcp__github_inline_comment__create_inline_comment` covers inline comments on code. `Read,Write,Edit` covers file operations, and `Bash(git:*)` covers Git operations. In the guide's example workflows, these names are passed to `--allowedTools` inside the `claude_args` input. Its documentation sync example combines the file and Git permissions:

```yaml
claude_args: |
  --allowedTools "Read,Write,Edit,Bash(git:*)"
```